A systems administrator has several Python versions on a shared build server, and the one that answers to plain `python` isn't the one he wants. He is running the Text-to-SQL cookbook's evaluation from Anthropic's claude-cookbooks repository, where promptfoo by default runs `python` in the shell.

To override that choice, he sets the `PROMPTFOO_PYTHON` environment variable. According to the cookbook's evaluation README, the variable accepts two kinds of value. One is a path to the binary:

```
export PROMPTFOO_PYTHON=/path/to/python3.11
```

The other is just the name of an executable that is in his PATH:

```
export PROMPTFOO_PYTHON=python3.11
```

With either form set, promptfoo uses that Python binary in place of its default.